The `crm-autopilot` skill, part of Anthropic's small-business plugin, gives Claude two rules for avoiding duplicate HubSpot contacts. First, always normalize an email address to lowercase before looking it up. Second, announce the creation of a new contact before writing it, so the owner can catch misses. The skill's Good example reads: "Searched HubSpot for `sarah.lin@acme.com` (case-insensitive) — no match. Creating new contact: Sarah Lin (sarah.lin@acme.com). Announcing before write."